A research team lead offers several models in Claude Desktop and wants analysts to work with 1M context. She had set a preference for it, yet people still began sessions on other picker entries, and only the first model's starting selection seemed to follow her setting.

That matches how releases before v2.31226.0 treated two managed settings, `inferenceModels[].prefer1m` (set on an entry in the model list) and `modelPrefer1mContext`: they only moved the starting selection of the first model. Claude Desktop v2.31226.0 (2026-10-08) changed this. For each model that offers 1M and has the preference, the model picker showed a single entry, and new sessions for that model started at 1M, whichever entry a user had picked before.

Her fix is to update the devices to v2.31226.0 or later and confirm that each intended model both offers 1M and has the preference.